When a conference ends, the developer of an event-planning assistant wants to freeze that year's accumulated venue and speaker notes. New runs should stop using them and nothing should be added, but staff still want to look things up afterward.

The notes are in a memory store, the persistent cross-session memory of Claude Managed Agents (beta), and archiving produces this state:

```
POST /v1/memory_stores/{memory_store_id}/archive
```

This operation, ArchiveMemoryStore, uses the beta header `anthropic-beta: agent-memory-2026-07-22`. Once archived, the store can't be attached to new sessions or written to. API reads still work, so a staff lookup page keeps functioning. Deletes and redaction, which clears the content of a stored memory version, also still work.

There is no unarchive. If next year's planning sessions might need to attach this store or add to it, the developer should leave it unarchived.